Launch week for a restaurant-reservation concierge on the Claude API (Claude Sonnet 5.5) leaves one config line blank: what the service does when old reasoning no longer fits the chat history it is sent with.

That line is `prefix_mismatch_behavior`, part of preserved thinking. Each `thinking` block's `signature` records the `system` prompt, `tools` and messages that preceded it, and the API requires a match when the block is replayed. Production has two choices. `"error"` fails the request. `"drop_block"`, meant as a stopgap, discards the reasoning after the edit and keeps serving.

The developer picks one and writes it into the request explicitly, under the header that enables the field. If a measured cause of mismatches is still unfixed, `"error"` is ruled out for production, so the concierge would run `"drop_block"` until that cause is gone.